**We have two SSO issuers on our self-hosted Claude Managed Agents server. How do I enable terminal login for both, and where do scopes go?**

You have to pick one of them. Terminal login uses the application whose client ID appears in `login_client_id`, a field of an `auth.issuers` entry, and only a single issuer can set it. `auth.issuers` is the list of OpenID Connect issuers whose tokens the server accepts.

The scopes requested at login go in `login_scopes`, which defaults to `[openid]` and needs `login_client_id`. Add the fields to the chosen issuer's entry, replacing the placeholder client ID with your application's:

```yaml
login_client_id: my-terminal-app
login_scopes: [openid]
```

The second line repeats the default, so it is needed only when you request different scopes.